Hana's budgeting widget is an MCP App in Claude, and only its newest copy should stay interactive. Copies compare keys over a `BroadcastChannel`. Some hold the server's `createdAt` and others a fallback `Date.now()`. She tried subtracting a fudge factor from client times, but a server timestamp from hours ago still loses to a fresh client one.

The fix is to record each key's origin and skip mixed comparisons, shown here in TypeScript:

```ts
type KeySource = "server" | "client";
let keySource: KeySource = "client";

function isYounger(other: { orderKey: number; seq?: number; instanceId: string; keySource: KeySource }) {
  if ((other.keySource === "server") !== (keySource === "server")) return false;
  if (other.orderKey !== orderKey) return other.orderKey > orderKey!;
  if (other.seq != null && seq != null && other.seq !== seq) return other.seq > seq;
  return String(other.instanceId) > String(instanceId);
}
```

The first check returns `false` when one key is server-made and the other isn't. Matching origins then compare `orderKey` (the timestamp), then `seq` (the server's monotonic counter), then instance ID. `isYounger` should run only after the widget's own key is finalized.